The Claude Code CLI is composable and follows the Unix philosophy: you can pipe input into it, run it in CI, or chain it with other tools. These uses take the form `claude -p` followed by a quoted prompt:

```bash
# Analyze recent log output
tail -200 app.log | claude -p "Slack me if you see any anomalies"

# Automate translations in CI
claude -p "translate new strings into French and raise a PR for review"

# Bulk operations across files
git diff main --name-only | claude -p "review these changed files for security issues"
```

The first command feeds in log lines, the second automates translation in CI, and the third passes in a list of changed files.